Before a new report template is distributed for the first time, it is to be reviewed for compliance approval. That instruction closes the list of important notes in client-report, the skill in the meeting-prep-agent plugin of Anthropic's GitHub repository anthropics/financial-services that produces client-facing performance reports for quarterly or annual distribution.